**Retrospective: the dashboard key that couldn't see activity events**

*What we built.* An internal dashboard shows organization-wide activity events for our Claude Console organization. Those events come from the Activity Feed, which is part of Anthropic's Compliance API.

*First attempt.* We started with an access token that had the `org:admin` scope. It was the wrong credential: in a Console organization, a token doesn't read the Activity Feed, and only a Console Admin API key does.

*Second attempt.* We reused an older Console Admin API key and enabled the Compliance API for the project. The feed stayed unreadable, because the key predated the enablement. A key created before the Compliance API is enabled can't read the feed, and the remedy is a new key in its place.

*What worked.* With the Compliance API already on, a colleague who holds the admin role opened `platform.claude.com/keys/admin-keys`, clicked **Create admin key**, entered a name, picked a key expiration, and clicked **Add**. The Console then showed a secret beginning with `sk-ant-admin01-`. It reveals the complete value just that once, so she moved it into our secrets manager before leaving the page.

*A side effect we recorded.* Any key created while the Safety Cases API is available to an organization can also read that organization's Safety Cases and respond to them. The creation flow has no option for excluding this access.

*Changes to our process.*
1. Confirm that the Compliance API is enabled before anyone creates a key meant for the feed.
2. Have the secrets manager open before clicking **Add**.
3. Keep the list of people who can create and hold Admin API keys short.